Name clashes can arise when you point Claude Desktop at a new Cowork storage folder that already has content. On a version released before December 17, 2026, the file already sitting there may be overwritten, which makes an empty destination the safe choice. Later versions set the differing file aside, and you should review it for changes you want before removing it. You'll find it in a subfolder whose name starts with `Replaced files`.